Tomasz works on computer vision, and his co-author works on language. For a joint survey they need a search that covers the conferences of both fields and also picks up preprints. Tomasz wonders whether one tool draws on all of those places.

Lacuna Research, a connector that gives Claude literature search over machine learning and AI research, takes its papers and preprints from arXiv, OpenReview and major ML venues. Its listing on the Claude marketplace names five venues outright: NeurIPS, ICML, ICLR, CVPR and ACL. The list ends with "and more", so these five are examples and not the complete set; the listing puts the total at 6,200 venues.

The pair can therefore check their target conferences against the named ones, then have Claude search through the connector for papers on their survey topic.